A platform administrator is connecting an AI agent to his company's incident system and needs to know how the agent will prove it is allowed in. Some of his colleagues would sign in with their own accounts, while a scripted setup he maintains already holds a credential string. The company uses Rootly, and the Rootly MCP server, listed as a connector in the Claude marketplace, supports two ways to authenticate: OAuth2 login or API token auth. With OAuth2 login, a person signs in to grant access. With API token auth, the connection presents a token for the Rootly API. He can pick whichever of the two matches each setup, since the server accepts both.